**`health` in the testdino-runs skill**

`health` is the TestDino tool that the `testdino-runs` skill tells Claude to call at the start of a session when the project is still ambiguous, or when `projectId` is not known. The skill belongs to the TestDino plugin in anthropics/claude-plugins-community. TestDino's README uses the same tool to verify access with this prompt:

```text
Use the TestDino connector. Call health and tell me which projects I have access to.
```

According to the README, the reply should include the user's identity, connector scope and usable `projectId` values.